Task budgets (beta on the Claude API, limited to supported models) give the model a visible token allowance, and their effect was measured on coding in Anthropic's published runs. As the budget tightened, pass rate slipped a few points and cost per task fell by a much larger share. The efficiency is not free, and the pass-rate price increases the tighter the budget gets. Treat these results as directional and test on your own eval.